**We made our key at the parent organization level, thinking it would see Claude Academy enrollments for every organization beneath it. It gets a 404. Why?**

A parent organization's key is one of two things that make the Admin API's `GET /v1/organizations/academy/enrollments` return 404. The fix is a key created in claude.ai in the organization whose enrollments you want.

Check the second cause too, because the error is identical and won't tell you which one applies. An organization that has HIPAA readiness enabled also gets the 404. That case has no fix, since the endpoint isn't available to such an organization.